Priya builds a support-reply prompt for an online furniture shop. After each edit she reads a handful of answers and decides by gut feeling whether they improved. Her teammate disagrees with half of her verdicts, and neither can prove anything.

She needs a grader, the scoring component of a prompt evaluation workflow as taught in Claude Academy's course on Claude with Google Cloud's Vertex AI. A grader takes the model's output and returns measurable feedback, which serves as an objective signal about quality. That feedback is typically a number between 1 and 10, where 10 represents high quality and 1 represents poor quality. Once each support reply passes through a grader, Priya and her teammate have numbers to discuss instead of impressions.